**`Logger.new($stderr)` for a Ruby MCP server**

`Logger.new($stderr)` builds a Ruby logger that writes to standard error (stderr). It follows the recommended practice for a Ruby Model Context Protocol (MCP) server, which is to use a logging library that writes to stderr or to files. In a STDIO-based server it replaces `puts "Processing request"`, which would write to stdout and corrupt the JSON-RPC messages.

```ruby
require "logger"
logger = Logger.new($stderr)
logger.info("Processing request")
```